# Schema Notes: Storing Workflow Run Events from Several SDKs

Our services are written in different languages and all record workflow run events from Claude Managed Agents (beta). A workflow run is one execution of a program that an agent wrote to direct many agents, each in its own session thread. These notes define the shared columns.

**`run_id` (nullable).** Each `workflow_run.*` event has an ID shaped like `wrun_…`. It lacks a value only on a `workflow_run.error` when no run was created. Writers must normalize these forms:

| Language | Field | No-value form |
| --- | --- | --- |
| Python, Rust | `workflow_run_id` | `None` |
| Ruby | `workflow_run_id` | `nil` |
| Java | `workflowRunId` | `Optional.empty()` |
| Go | `WorkflowRunID` | `""` |
| C# | `WorkflowRunID` | `null` |
| PHP | `workflowRunID` | `null` |

**`thread_id`.** Thread status events come on the session's event stream and name their thread in `session_thread_id` (Java `sessionThreadId`, PHP `sessionThreadID`, C# and Go `SessionThreadID`). Fill the thread-to-run table from `session.thread_created`, because a run's threads are those whose creation event carried its ID.

**`name`, `description` (free text).** Don't use these as keys. For runs and phases alike they are model-written and may echo the request's words, and the server can assign a run's `name`.

**`error_type`.** A run whose `result` is `error` has one of these types:

- `program_error` points to the workflow itself: failed code, a broken rule that isn't a limit, or a thread that failed or couldn't be created and that the workflow allowed to end the run.
- `timeout_error` records that the run hit its lifetime limit.
- `thread_limit_error` records that the workflow started more agents than the limit allows.
- `unknown_error` covers a run that the server couldn't continue, or one that passed another server limit on workflows.